Organizations that want Claude to work with their iManage content while leaving the documents where they are can look to a connector in the Claude marketplace. The listing says that documents remain in iManage "without bulk exports or replication," and that a single open protocol, MCP, takes the place of custom integrations. This product is the iManage Work Connector for MCP, listed as iManage Work.